Before an Android app built on the Zoom Meeting SDK can check AI Companion in an embedded meeting, it needs a controller object, and getting one takes two calls. As shown in the partner-built Zoom plugin for Claude, the Java code imports `us.zoom.sdk.*` and first asks the `ZoomSDK` instance for the in-meeting service. It then asks that service for the controller, and the result is an `InMeetingAICompanionController`.

```java
import us.zoom.sdk.*;

InMeetingService inMeetingService = ZoomSDK.getInstance().getInMeetingService();
InMeetingAICompanionController aiController = inMeetingService.getInMeetingAICompanionController();
```